**Claude Code rate limit recommendations for teams of 50 users or more**

Per-user TPM (tokens per minute) and RPM (requests per minute) recommendations help an admin size rate limits for Claude Code in a Claude Console (API) organization. For larger teams the recommended values are:

| Team size | TPM per user | RPM per user |
| - | - | - |
| 50-100 users | 25k-35k | 0.62-0.87 |
| 100-500 users | 15k-20k | 0.37-0.47 |
| 500+ users | 10k-15k | 0.25-0.35 |

The resulting limit covers the organization as a whole and isn't enforced per person.